A conflicts status of `pending` or `not-run` gets flagged near the top of a matter briefing in Anthropic's claude-for-legal repository. It is the last of six opening fields, after status, risk rating (shown with severity × likelihood), materiality, outside counsel and the last-updated date. Ahead of those fields is a work-product header whose content depends on the user's role, as set in the plugin config. This opening layout belongs to the template of the litigation-legal plugin's `matter-briefing` skill.